**Why setup shapes Claude Code's results at scale**

Teams evaluating Claude Code often concentrate on a model's benchmarks and its performance on test tasks. Anthropic, in an article dated May 14, 2026, described the belief that the model solely defines Claude Code's capabilities as one of the most common misconceptions about the product. It argued that the harness, its word for the ecosystem built around the model, does more to determine performance than the model alone.

The way Claude Code moves through code helps explain this position. It works as a software engineer would, walking the file system, opening files, running grep to find what it needs and following references across the codebase. It operates locally on the developer's machine, and no codebase index has to be built, maintained or uploaded to a server. Anthropic calls this agentic search. With no embedding pipeline or centralized index, each developer's instance works from the live codebase, which avoids the failures that come from a stale index.

The approach carries a tradeoff. It performs best when Claude begins with enough context to know where to look, and that context is layered in through CLAUDE.md files, which Claude reads at the start of each session, and skills, which load on demand. Asked to find all instances of a vague pattern across a billion-line codebase, Claude Code reaches context-window limits before the work begins.

The environments Anthropic described make such context important. As of that article, Claude Code was in production in monorepos of multiple millions of lines, in legacy systems decades old, in distributed architectures covering dozens of repositories, and at organizations employing thousands of developers. In these places build commands may differ in every subdirectory, and legacy code may be spread over folders that have no shared root.